**A final `assistant` message in the Claude API messages list**

The `assistant` role, used on the last entry of the messages list, let a developer influence Claude's response through the content placed there. The Claude Cookbook guide "Retrieval augmented generation" (July 2, 2024, written for older Claude 3 models) treated two details as essential to this Claude API technique: the content had to occupy the last position, and it had to carry the `assistant` role. An answer that left out position and role was graded as incomplete and potentially misleading.